After a 503, Wen's pipeline marks a plugin upload as "nothing saved" and moves on. For one particular error, that label is wrong.

When Create Plugin Version (`POST /v1/organizations/plugins/{plugin_id}/versions`) in the Plugins API answers HTTP 503 with `registration_pending` in `error.details.error_code`, the version was stored but is not yet usable. A later version create on the same Plugin completes it. Wen's pipeline should check for that code, record the version as stored but pending, and plan another version create on that Plugin. Such a call counts toward the limit of 60 requests per minute per organization, shared by all Plugins API requests that create, change, or delete something.

The Plugins API is offered to Claude Enterprise organizations only, and not to Claude Platform (Claude Console) organizations or organizations with HIPAA readiness enabled.